To have Claude Code fix a flaky test and update API documentation at the same time, give each job its own cloud session. Running `claude --cloud "Fix the flaky test in auth.spec.ts"` and then `claude --cloud "Update the API documentation"` yields two sessions, because every `--cloud` command starts a separate, independent one. After either finishes, two paths are open: create a PR at claude.ai/code, or teleport that session into your terminal and carry on from there.